Before giving up, most nf-core pipelines try again without user action, using 2x resources and then 3x resources. When a run stops with code 1, the code signals only a general error, so the place to look for what went wrong is `.nextflow.log`. Both points come from the exit code guidance in the nextflow-development skill's troubleshooting reference, which is included in the bio-research plugin of Anthropic's knowledge-work-plugins repository.